The Better Stack plugin for Claude includes six skills, which are named guides and references loaded for particular tasks. They are `chart-alerts`, `chart-generation`, `chart-styling`, `collector-queries`, `connect-betterstack` and `dashboard-builder`. Three of the names begin with `chart-`, while the other three concern Collector queries, the connection to the Better Stack MCP server, and dashboards.